# Questions and Answers: Write Operations in the Claude API's Organization Endpoints

**How is an RBAC Group created?**
Among the Claude API's beta Organization endpoints, `POST /v1/organizations/rbac_groups` creates an RBAC (role-based access control) Group in the Claude Enterprise tenant. The source type of any group created via the API is `"direct"`.

**Which calls add or remove a spend limit?**
`POST /v1/organizations/spend_limits` sets one, and `DELETE /v1/organizations/spend_limits/{spend_limit_id}` deletes one. The same two paths accept `GET`, which lists the organization's limits on the first path and retrieves a limit by ID on the second.

**How is a spend limit increase request settled?**
A pending request is approved by a `POST` to `/v1/organizations/spend_limit_increase_requests/{spend_limit_increase_request_id}/approve` and denied by a `POST` to the same path ending in `/deny`. Beforehand, `GET /v1/organizations/spend_limit_increase_requests` lists the requests, most recent first, and a `GET` with a request's ID appended retrieves that request.

**Do other endpoints end in an action word?**
The tunnel endpoints do, although all of them are Deprecated. Archive Tunnel, Reveal Tunnel Token and Rotate Tunnel Token are these calls:

```
POST /v1/organizations/tunnels/{tunnel_id}/archive
POST /v1/organizations/tunnels/{tunnel_id}/reveal_token
POST /v1/organizations/tunnels/{tunnel_id}/rotate_token
```

The read calls, `GET /v1/organizations/tunnels` and `GET /v1/organizations/tunnels/{tunnel_id}`, are Deprecated too.

**What about tunnel certificates?**
Creating one is `POST /v1/organizations/tunnels/{tunnel_id}/certificates`, and archiving one is `POST /v1/organizations/tunnels/{tunnel_id}/certificates/{certificate_id}/archive`. Listing uses `GET` on the `certificates` path, and fetching a single certificate uses `GET` with `/{certificate_id}` added. Each of the four is Deprecated.